When a nonprofit staff member wonders whether she may connect tools to Claude or give it donor information, her organization's own AI use policy is something Claude can consult. One worked example has a development associate put those questions to Claude, which looks at the policy and reports its contents back to her. Claude Academy presents that example in its tutorial "Claude for nonprofits in action: AI policy".